**How many event types do I need for attestation alerts in Security posture?**

*Trying to size the parsing work before I start.*

One. All five sample attestation rules read activities of type `org_security_control_attestation_updated` from the Claude Compliance API Activity Feed, so each query begins with the same condition:

```sql
type == "org_security_control_attestation_updated"
```

The rules differ in what follows. One looks for an accepted risk (`status == "accepted_risk"`), and another for a control attested as Failed (`status == "control_failed"`). A third catches an editor outside your allowlist, a fourth catches a burst of changes by one person, and the fifth catches an attestation that ended automatically (`action == "lapsed"`). They all assume that your security information and event management (SIEM) system stores these activities.